A consultant wrapping up a project has used Claude Code on her laptop for weeks, signed in with her claude.ai account. She cleared some local files and now wants Anthropic's copies of those sessions removed too.

Claude.ai has a control for that request. She searches **Settings** on claude.ai for **Delete sessions stored by Anthropic**, then selects **Delete**. This asks Anthropic to delete its copies of the sessions she ran on her computer with that account.

Selecting **Delete** can also remove her Remote Control sessions from claude.ai/code. Those are sessions that execute on her machine while the conversation syncs across devices. Some may still be listed afterward, either at claude.ai/code or among her archived sessions, and she deletes any leftovers the same way as cloud sessions.